On the Windows machines at an engineering firm, a support technician studying process logs sees that a very long shell command from Claude Code was handed over in several pieces, not as one string. Her team's in-house log viewer expects a single piece, and she asks whether the behavior can be switched off.

It can. On Windows, Claude Code may split a long Bash command into multiple arguments, and the setting `disableWindowsBashCommandSplit` stops it from doing so. The setting concerns Windows only. Its scope is `Managed`: it can go only in the settings that the organization deploys, not in `~/.claude/settings.json`, `.claude/settings.json`, or `.claude/settings.local.json`. She asks the administrator who maintains the firm's managed settings to add `disableWindowsBashCommandSplit`.